**Our company has outgrown self-serve on the Claude API. Who do I talk to, and what's on the table?**

Talk to Anthropic's sales team. There are two ways to reach them about enterprise pricing: email sales@anthropic.com, or contact sales from inside the Claude Console at platform.claude.com/spending/rate-limits.

Enterprise customers with specific needs can discuss four things:

- custom rate limits
- volume discounts
- dedicated support
- custom terms

Custom rate limits are the relevant item if you need more than Scale, the highest standard usage tier. Volume discounts are negotiated case by case, since the standard tiers use the listed model prices. Enterprise customers can also arrange invoicing and other payment methods.